A freelance developer named Tomasz has written a small Node program that offers tools, and he wants it to ship inside his Claude Code plugin and run on each user's machine.

This calls for a stdio Model Context Protocol (MCP) server, which Claude Code executes as a local child process. The `server-types.md` reference in the plugin-dev plugin's mcp-integration skill configures it with `command` and `args`, and its stdio examples carry no `type` field:

```json
{
  "my-server": {
    "command": "node",
    "args": ["${CLAUDE_PLUGIN_ROOT}/servers/my-server.js"]
  }
}
```

When the program needs a key or a logging level, Tomasz adds an optional `env` object to the same entry, which passes variables to the process:

```json
"env": {
  "API_KEY": "${MY_API_KEY}",
  "LOG_LEVEL": "debug"
}
```